**Confirming that generated code satisfies the tests**

To check that Claude Code's `AuthSystem` authentication class meets tests written beforehand, the developer reruns `pytest tests/test_auth_system.py -v` and looks for all tests to pass. That same command was expected to fail earlier, when no implementation existed. Anthropic's guide "Scaling agentic coding across your organization" labels this rerun Step 4, the "green phase", in the test-driven development example found in its appendix, Chapter 08.